An empty string is what the Python ticket classifier works with when a Claude API response contains no text block. When there is one, the classifier takes the text of the first such block and stores it for parsing into a summary and an intent. The selection in Anthropic's ticket routing example goes by block type rather than by position, testing `block.type == "text"` on each item of `message.content`:

```python
text = next((block.text for block in message.content if block.type == "text"), "")
```